Rosa manages a small events agency and has used AI for months in one way only. She asks a question, reads the answer, and then does the whole job herself. She wonders whether there is a way to hand over the job and not just collect advice about it.

Claude Cowork is the product that fits her need. Its central idea, which the Claude Academy course "Introduction to Claude Cowork" treats as its throughline, is that Cowork goes beyond chat and lets a person delegate real work to Claude. Everything else in that course builds on this idea, including memory, scheduled tasks and plugins. For Rosa, this means choosing a piece of agency work that she would normally complete herself and giving it to Claude in Cowork as a delegated task.